**Questions and answers: writing to Linear through GraphQL**

These answers come from the Linear GraphQL API reference in the `linear-api` skill of Anthropic's claude-tag-plugins repository.

*How can I find out which queries and mutations exist?*
Use introspection, in which the API describes its own schema. This query lists the root query fields with descriptions and the mutation fields by name:

```graphql
{ __schema { queryType { fields { name description } } mutationType { fields { name } } } }
```

*How do I see the fields of one type?*
Pass the type's name to `__type`. The example below inspects `Issue`, and the same shape discovers the fields of any other type:

```graphql
{ __type(name: "Issue") { fields { name type { name kind ofType { name } } } } }
```

*Can a mutation take `ENG-123` as its `issueId`?*
No. Mutations always require UUIDs, and neither `issueId` nor `teamId` inputs accept human-readable identifiers. The lookups `issue(id:)` and `team(id:)` do accept them, so run one of those first to get the UUID:

```graphql
{ issue(id: "ENG-123") { id } }
```

*What format should the text be in?*
Markdown is the format of `Issue.description`, `Comment.body`, `Document.content` and `ProjectUpdate.body`.

*Should I write `descriptionState` myself?*
The reference's advice is to write Markdown instead. Linear stores `descriptionState` in ProseMirror form and converts the Markdown itself.